**`fallbacks`: two kinds of request that reject it**

`fallbacks` is the parameter of server-side fallback, the Claude beta feature that retries a refused request on another model. Batch requests reject it, and so do Microsoft Foundry requests. Each returns a 400 `invalid_request_error`:

```text
requests[{index}] (custom_id='{custom_id}'): The `fallbacks` parameter is not supported for batch requests.
```

```text
The `fallbacks` parameter is not supported for Azure AI Foundry requests.
```

In both places, leave the parameter out and retry refusals without it.